**Preparing a machine to fetch public sequencing data**

Before reanalyzing a published GEO dataset with the bio-research plugin from anthropics/knowledge-work-plugins, a machine needs two things: Python at version 3.8 or later, and a network connection that can reach both NCBI and ENA. Adding `pyyaml` (for genome config) is optional, while `requests` is optional but recommended.

```bash
pip install requests pyyaml
```

These prerequisites belong to the GEO/SRA data acquisition workflow of the plugin's nextflow-development skill.